The tunnel client is the part of a Claude Enterprise MCP tunnel that opens the outbound connection to Anthropic. On connecting, it reports:

- The tunnel ID
- The route names that the organization chose, such as `docs`
- The tunnel client version and the proxy version
- The chart version, for deployments that use Helm

A route is the path along which the proxy forwards a request to an MCP server.